The **Review level** option in a repository's Edit dialog sets how thorough Claude Code Review is for that one repository. An Owner or Claude Ship admin reaches it by clicking **Edit** on the repository's row on the Claude Ship page in Organization settings. Its first option, **Default**, makes the repository follow the organization's level. A selection saves immediately and applies to reviews that start after the change.